# Questions and answers: wiring reporting and inventory into a merchant agent

These answers concern `/add-commerce-flow`, a command in the commerce-builder Claude Code plugin from the GitHub repository anthropics/commerce-agents.

**Which tools come with `performance-insights`?**
This merchant flow uses `get_business_snapshot`, `query_metrics` and `get_campaign_performance`, and shows results with `present_metrics`. A fourth tool, `run_analysis`, is part of the flow only when `enable_analysis` is set.

**What does `inventory-operations` use?**
It calls `get_inventory_alerts`, `get_order_issues`, `get_pending_changes` and `stage_inventory_action`. Its presentation tools are `present_digest` and `present_change_preview`.

**Does one of the two need more setup?**
`inventory-operations` can, because it includes a `stage_*` tool and `performance-insights` does not. If it is the agent's first flow with such a tool, it also needs the guardrails, the backend's `apply_change` and `discard_change`, and the approval surface written in the decision record, a section of the project's `CLAUDE.md`.

**Should a tool leave the registry for requests that do not need it?**
No. The command's rule, taken from the commerce-prompt-caching skill, is that a tool keeps a permanent slot in the registry whatever the request.

**What do write tools and presentation tools pass through?**
Write tools go through the role's gates, and presentation tools such as `present_digest` go through enrichment. A project on the Python path gets both with the executor that it imports.

**What happens when the inventory system is missing?**
The backend method for a missing system becomes a typed stub, and the flow runs against stubs first.